# Owners and initiators of remote sessions in the Compliance API

A remote session is a Cowork session that runs in an Anthropic-managed cloud environment. The Compliance API lists these sessions at `GET /v1/compliance/apps/sessions/remote`, and each entry answers two separate questions: who owns the session, and who set it in motion.

Ownership is described by `user` and `agent_id`. The `user` field holds the person who owns the session and is null when an automated agent owns it. At most one of `user` and `agent_id` is set on any session.

Initiation is described by `started_by_user`, an object with `id` and `email_address`. It names the person who initiated an agent-owned session, for example by mentioning Claude in Slack or via a scheduled trigger. The field is null in two cases. On a user-owned session it is null because the session's `user` started it. On an agent-owned session it is null when there was no human initiator.

Both objects survive a person's departure. If the owner or the initiator is no longer a member of an organization that the API key may read, the object is still populated, with `email_address` set to null. In `started_by_user`, the `id` remains set so that attribution is preserved.

Where the data comes from also matters. The list endpoint returns the initiator's address for people who are still members of an organization the key may read. The messages endpoint, which serves a session's transcript, does not resolve email addresses, so `started_by_user.email_address` is always null there. A null address from the messages endpoint therefore says nothing about whether the person has left.